**Will replacing angle brackets break my coding agent?**

*I heard outside text should be escaped before it goes into a Claude Platform tool result. My agent reads customer emails but also edits source files. Same treatment for both?*

Treat them differently. For third-party text such as the emails, replace `<` with `&lt;` and `>` with `&gt;` before you put the text in a result. In Python:

```python
escaped = text.replace("<", "&lt;").replace(">", "&gt;")
```

Skip the escaping for text that Claude must see exactly, and source code that it edits is the standard example. Escaping lowers the risk from prompt injection, meaning planted text that tries to redirect Claude, but doesn't remove it. Tool output remains untrusted either way, so keep enforcing risky steps in your own code.